A travel-planning assistant built in Go holds long conversations, and somewhere in the middle of them the repeated prompt content stops being reused. The developer has been dumping consecutive requests to files and comparing them by eye.

Cache diagnostics, part of prompt caching on the Claude API, is the feature for looking into this. In the Anthropic Go SDK it is requested through the `Diagnostics` field, which is sent on every turn of the conversation. From the second turn onward, the field carries the ID of the previous message:

```go
Diagnostics: anthropic.DiagnosticsParam{PreviousMessageID: anthropic.String(previous.ID)},
```

Here `previous` is the message returned on the prior turn, so the assistant's loop keeps that response and replaces it after each call. The opening turn has no earlier message and sends `PreviousMessageID: param.Null[string]()`, using the SDK's `packages/param` package.